Hana finished an RNA-seq analysis in Claude Science, and labmates want to repeat it on their samples. On a Team or Enterprise plan, she can share the pipeline as a skill, a saved set of steps that others can run.

1. In the chat where she ran the analysis, she asks Claude: "Package this RNA-seq pipeline as a .skill file for my lab. Include the scripts, package versions, and quality control thresholds. Leave out data and keys."
2. She selects **Save skill** on the `.skill` file that Claude sends.
3. In a new chat, she tests the skill on a dataset she knows well.
4. She opens the skill's menu in her skills at claude.ai/customize/skills/yours, selects **Share**, and adds her teammates.